An IT administrator maintains internal tooling built on the assumption that Claude Code looks up web pages directly, without a helper agent in between. He wants that behavior for everyone in the company.

The helper is the built-in `web-fetch` subagent, and a deny rule turns it off:

```json
{
  "permissions": {
    "deny": ["Agent(web-fetch)"]
  }
}
```

An individual can put the rule in a settings file. To cover the organization, he places it in managed settings. If the organization sets `allowManagedPermissionRulesOnly`, managed settings is the only place that works, because Claude Code then ignores this deny rule in a user's own settings files.

To confirm, he starts a new session, asks Claude to fetch a page, and checks that the subagent's signs are gone: no terminal prompt titled `Fetch · from the web-fetch agent`, and no **Agent** row for the fetch in VS Code.